Reading her logs, an engineer at a ticketing company sees that her computer use agent turns to its stronger helper model six or seven times per conversation. She wonders whether caching that helper's input is worth enabling.

The helper is the advisor in the Claude API's advisor tool (beta), which an executor model consults mid-generation for a plan or course correction. The relevant control is advisor-side caching, meaning caching of the advisor's prefix.

Anthropic's May 13, 2026 article "Best practices for computer and browser use with Claude" says that on multi-call conversations, caching the advisor's prefix pays off after roughly three consults. Her six or seven consults are past that point, while a conversation with only one or two would fall short of it. For a starting value, Anthropic's computer use reference implementation defaults to 5-minute ephemeral caching for the advisor.